Request-level `cache_control: { type: "ephemeral" }` sits beside `model`, `max_tokens`, `system` and `messages` in a Claude API Messages call. In that position it makes prompt caching automatic: the API caches the last cacheable block in the request, and no content block needs a marker from the developer. The TypeScript SDK call below uses this placement.

```typescript
const response = await client.messages.create({
  model: "claude-opus-5-6",
  max_tokens: 16000,
  cache_control: { type: "ephemeral" },
  system: "You are an expert on this large document...",
  messages: [{ role: "user", content: "Summarize the key points" }],
});
```